Implementers in a migration run with Anthropic's Claude Code Migration Kit learn about the gap inventory through the rulebook, so the rulebook needs a rule pointing to it. For the pointer to work, the inventory of per-site translation decisions sits at a fixed path that is committed. Claude only queues the delegating rule, which in the human's words is "applied by me with the first amendment batch, never by you." These instructions come from the kit's gap inventory prompt, `prompts/02-gap-inventory.md`.